**Q: I want a Python script that asks Claude for a packing list. Which SDK method sends the prompt, and what do I pass it?**

Use `client.messages.create` from the Anthropic Python SDK (`pip install anthropic`). The Claude API quickstart passes it three arguments: `model`, `max_tokens` and `messages`, which is a list of dictionaries that each have a `role` and `content`.

```python
import anthropic

client = anthropic.Anthropic()

message = client.messages.create(
    model="claude-opus-5-6",
    max_tokens=1000,
    messages=[{"role": "user", "content": "Write a packing list for a three-day hike."}],
)

for block in message.content:
    if block.type == "text":
        print(block.text)
```

`anthropic.Anthropic()` gets no arguments here. The SDK reads `ANTHROPIC_API_KEY` automatically, and when that variable isn't set it uses the credentials from signing in with `ant auth login`. Save the file as `quickstart.py`, the name the quickstart uses, and start it with `python quickstart.py`.